**Q: I keep telemetry switched off on my subscription, and a colleague uses Claude Code through Bedrock. Neither of us gets idle compaction, right?**

As of Claude Code 2.1.314, that's mistaken for you and depends on one condition for your colleague. Idle compaction is the feature that summarizes a long conversation that has been left idle. Version 2.1.314 changed it to also run for subscribers who have telemetry turned off, which covers your case. The same release made it run on Bedrock, Vertex, Foundry and LLM gateways once the one-hour prompt cache is on. Your colleague on Bedrock therefore gets idle compaction when that one-hour cache is turned on.